Nothing has been switched on yet in the brand-new Google Cloud project that Hana opened to hold an encryption key for her Claude crossword-clue generator. She wants a list of what to enable so she doesn't stall midway.

Setting up customer-managed encryption keys (CMEK) for Claude with Google Cloud KMS calls for three things in that project:

1. The Cloud KMS API is turned on.
2. The person doing the setup can create key rings and keys and set IAM policy on them, through `roles/cloudkms.admin` or an equivalent.
3. Cloud KMS Data Access audit logs are on, both Data Read and Data Write.

The third item is easy to overlook in a fresh project, since those logs are off by default. Turning them on is what lets Cloud Logging record Anthropic's use of Hana's key.